Programmers of a film festival want one tool to find similar submissions from synopses, stills, and long director statements, and then to put the best matches first. The developer, who builds on Claude Platform, wonders whether that takes several suppliers.

Anthropic has no embedding model of its own. One provider that covers both jobs is Voyage AI by MongoDB, which makes two kinds of product. Embedding models turn content into vectors so similarity can be measured. Rerankers take a query and a list of documents and return them ranked by relevance.

The embedding models include four types:

- General-purpose, such as `voyage-4`, for synopses.
- Multimodal, such as `voyage-multimodal-3.5`, for text interleaved with images or video.
- Contextualized, such as `voyage-context-4`, for chunks of long statements.
- Domain-specific, such as `voyage-law-2` for legal retrieval.

A reranker such as `rerank-3` handles the final ordering. Other vendors deserve assessment too.